**Q: I've never described a UI for an agent before. How much detail does the long-horizon coding agent demo expect for each screen?**

It expects a specific description of every page or view. The `pages_and_interfaces` part of `BUILD_PLAN_TEMPLATE.md` in `anthropics/riv2025-long-horizon-coding-agent-demo`, the template for a project's `BUILD_PLAN.md`, lists what each page needs: its layout structure (header, sidebar, main content areas), its components and their behavior, and its user interactions (click, drag, keyboard shortcuts). Each page also needs its empty states, loading states and error states. The template tells authors to be specific about UI behavior because, in its words, "the agent builds exactly what you describe," and it warns that "Vague descriptions produce vague UIs."